No custom integration code is needed to connect Claude to an nCino mortgage pipeline, by the account of the Claude marketplace listing for the plugin that makes the connection. That plugin is nCino Mortgage LO MCP. The listing pairs the no-code claim with the plugin's basis in the open Model Context Protocol, and it describes the plugin as "Secured with OAuth 2.0 and PKCE, permission-aware, and fully audited."